Enrichley, the B2B lead plugin on the Claude marketplace, recommends an order of work: build a precise company list first. The reason it gives is that enrichment spend and outreach then go toward prospects that fit. In the plugin, Company Lookalike is the feature that finds and scores similar companies, while People Search and Email Finder supply decision-makers and their work emails.